**Inbound rules for the self-hosted Agent Proxy VM**

The self-hosted Agent Proxy, a public beta component that carries traffic for Claude Code's self-hosted runners, needs its inbound access limited on the VM where it runs. When the cloud offers a network firewall or security groups, the proxy's inbound rules belong there. Those rules let the listener (port 8443 in Anthropic's examples) accept connections only from the runners' network or a TLS terminator in front of the proxy. After setting them, confirm that no broad internal rule in the cloud network opens the listener anyway.